Debugging a Claude-powered ski resort concierge is slow because its test logs merge Claude's reasoning, the snow lookup and the lookup's answer into one assistant message.

Trace files in the `/claude-api build-eval` layout, `traces/<id>_rep<k>.json`, keep these apart. Each tool call is its own `{role: "tool_call", name, content}` entry, with the pretty-printed arguments as `content`. Each tool result is a `{role: "tool_result", content}` entry. Extended thinking goes in the optional `thinking` field of the assistant or `tool_call` turn that it preceded.

```json
[
  {"role": "tool_call", "name": "get_snow_report",
   "content": "{\n  \"slope\": \"north\"\n}",
   "thinking": "Need today's depth."},
  {"role": "tool_result", "content": "{\"depth_cm\": 85}"},
  {"role": "assistant", "content": "The north slope has 85 cm."}
]
```

Here the thinking came before the lookup, so it sits on the `tool_call` entry.